A two-person team sells a contract-summarizing tool to law offices. Every month they export token counts per firm into a spreadsheet, add them to invoices, and chase the firms whose usage outran their plan. They would prefer that each firm simply pay for its own AI usage.

Linked billing, a beta feature of the Claude API, fits this arrangement. With it, a product's customers pay for the Claude usage in that product through their own Claude organization. The law firm's organization covers what the firm uses in the tool.

One piece of work comes first. The developer registers the product as an OAuth app in the Claude Console and gives the back end an identity that can bill customers. That setup happens once for the product, and no customer can link until it is done.